**Once an AWS account shows Linked in Anthropic's portal, am I finished if the whole point was sending user profile IDs?**

One task remains, and it's a message rather than a button. When you link cloud accounts in the Verification Portal in order to send user profile IDs, let your Anthropic account team know afterward which accounts or projects you linked. If you linked two AWS accounts and a Google Cloud project for this purpose, name all three. For this use, the link should be made from the organization that creates your user profiles. If you're also linking for a program that belongs to a different organization, ask your account team which organization to use before you link, since you can't move the account yourself.